**Code review: a retrieval grader that rewards silence**

This Python grader scores a Claude API retrieval app. Some cases have no matching document, so "none" is a valid answer. The helper and field names belong to the team's own harness.

```python
def grade(case, row):
    try:
        found = parse_matches(row["output"])
    except ValueError:
        found = []
    return found == case["expected"]
```

**Comment 1: the `except` branch invents an answer.** Unparseable output becomes `[]`, the same value produced when the model states that nothing matches. Asserting a negative and failing to answer are different events. With one label for both, a runner that errors on every input scores the same as one that searched carefully and found nothing. Empty, crashed, truncated and unparseable responses all need a label distinct from the stated negative. Detection and classification evals share this risk.

**Comment 2: the function ignores how the response ended.** Rows that produced output should carry `stop_reason`, and a response that hit `max_tokens` should carry `status: truncated`. As written, a clipped list that parses is compared with the expected list and marked wrong, while one that fails to parse can pass a "none" case. Truncated rows should be counted and shown, and kept from being averaged in as wrong.

**Comment 3: partial output can pass.** If a call ends in a `schema_enforcement_failed` stop and the app does not recover, the fragment left behind still reaches `parse_matches`. That partial output must never be scored as a pass. Record the stop as a graded outcome under its own metric, as is done for refusals, and do not file it as an error.